Tool calls as text and internal XML tag leakage are two occasional artifacts of Claude Opus 5 with thinking disabled. Integrations that must keep thinking off can mitigate both with a single instruction:

```text
When you use a tool, you may say a brief sentence first. If no tool can express what the user asked for, say so instead of guessing. Do not include internal or system XML tags in your response.
```

Avoid naming thinking tags specifically, since that wording is less effective than this general form.